**My C++ app using the Zoom Windows Meeting SDK compiles, but none of my event handlers ever get called. What's going on?**

The likely cause is a missing Windows message loop. The `zoom-meeting-sdk-windows` skill in the partner-built Zoom plugin (anthropics/knowledge-work-plugins) says that Zoom Windows Meeting SDK callbacks do not fire without one. It marks the point as critical, calls it the number one reason callbacks fail to fire, and says, "This was the hardest issue to diagnose!" In its list of the most critical issues from real debugging, the skill attributes callbacks not firing to the missing loop and puts the figure at "99% of issues". Its guide to the problem is `troubleshooting/windows-message-loop.md`.